# Two Availability Checks in the Zoom Apps SDK, Compared

The running-contexts guide in the zoom-apps-sdk skill of the partner-built Zoom plugin for Claude (repository anthropics/knowledge-work-plugins) gives a Zoom App two ways to learn what it can call. It recommends using both.

| | `getSupportedJsApis()` | `configResponse.unsupportedApis` |
|---|---|---|
| How it is obtained | A separate call, `await zoomSdk.getSupportedJsApis()` | A property of the response that `zoomSdk.config()` returns |
| What it reports | A list named `supportedApis` | Capabilities the app requested that are not available |
| Reason the guide gives | Not all APIs are available in all running contexts | The current Zoom client version may lack a requested capability |

**The positive check.** A running context is the surface of the Zoom client where the app is loaded, for example `inMeeting` or `inMainClient`. Because API availability varies across these contexts, the guide has the app look up a name in the supported list before offering a feature. Finding `'runRenderingContext'` there, for instance, tells the app that the Layers API is available:

```javascript
const { supportedApis } = await zoomSdk.getSupportedJsApis();

if (supportedApis.includes('runRenderingContext')) {
  // Layers API is available
  showLayersButton();
}
```

**The negative check.** An app names the capabilities it wants in the `capabilities` array it passes to `config()`. Once `config()` has returned, the guide advises looking at `configResponse.unsupportedApis`, which covers those requested capabilities that the user's current client version does not provide.

The guide presents the `unsupportedApis` check as an addition to `getSupportedJsApis()`, not as a replacement for it.